The diff mod's pane in Claude Code (`/diff`) waits after a slow fetch, which the built-in panel does not do. A fetch is slow when its reads, not counting the hunks, took longer than 150 ms, the delay that already groups refreshes. The next fetch caused by an edit, a command or a moved HEAD then waits that long once the fetch ends, at most 30 seconds. After a fetch that read nothing because git timed out, the pane waits at least 10 seconds, doubling with each timeout in a row up to a minute.